A friend who receives a copied link to a Home Screen widget that Claude made won't be able to open it, since the link works for the owner alone. The friend's option is to ask Claude for a widget of their own. Sharing isn't available, in the app or on the web, for custom widgets, the Claude for iOS beta on Pro, Max, and Ultra plans.